The exception for API keys lifts the default rule that stops API keys from performing sensitive actions in the Claude Admin API, meaning requests that can change access, weaken protections, or move an organization's data. An admin of the Claude Console organization makes the exception. It exists for two situations: a tool is unable to send an access token, or an automated job has to manage admins.